The status pill in the artifact style of Anthropic's Small Business plugin is a small stamp-like tag, not a rounded pill-shaped badge. It is rectangular with a 3px radius, uppercase and letter-spaced, in weight-600 `--text-xs` body font. Only semantic colors are allowed, each used as text on its `-soft` background.

```css
.status {
  display: inline-block;
  padding: 0.15rem 0.55rem;
  border-radius: 3px;
  font: 600 var(--text-xs) var(--font-body);
  text-transform: uppercase;
  letter-spacing: 0.04em;
}
.status--good { background: var(--good-soft); color: var(--good); }
.status--warn { background: var(--warn-soft); color: var(--warn); }
.status--critical { background: var(--critical-soft); color: var(--critical); }
```